The same risk can deserve different ratings at different companies: it might be "Medium" at a business with no consent decree and "High" at one operating under such a decree. To keep an assessment from being generic, it is checked before finalization against the Risk calibration entry in `~/.claude/plugins/config/claude-for-legal/product-legal/CLAUDE.md`, so that it matches the company's real risk appetite, litigation history and regulatory posture. This calibration check is a step in feature-risk-assessment, from the Product Counsel plugin in Anthropic's `claude-for-legal` repository.